**I'm on the Data retention page but only see one workspace's settings. How do I edit the org-wide EFS rules?**

The selector at the top of that page is probably set to a workspace. Switch it to **Organization**, then look for **Policy for new workspaces**. That's where you both set the policy the first time and change it later. The page is at https://platform.claude.com/data-controls/retention in the Claude Console.

This policy belongs to Enterprise Frontier Safeguards (EFS), which is in beta on Claude Platform, and it selects the settings for workspaces created from then on. Workspaces that already exist aren't changed by it. For one of those, switch the selector from **Organization** back to the workspace and turn on EFS there.